**If I grab a terminal session with `/resume` in Claude Desktop, that forks it, right? I'd rather not end up with two diverging copies or lose it from the CLI.**

It doesn't fork. When the Code tab in Claude Desktop picks up a Claude Code CLI session through `/resume`, it continues that same session, with the full conversation and context, and no copy is made. Because it remains one session, the terminal can still find it afterwards:

```bash
claude --resume
```

Close the session in the terminal before you pick it up in Desktop. The Desktop `/resume` command works in local sessions and isn't available in SSH, WSL, or cloud sessions.